At Omar's company, Linux dev boxes reach the internet only through a proxy, and they rely on an internal CA certificate. His laptop is already set up for the office network, so he assumes that Claude will be fine working on the dev box from there.

With an SSH session in Claude Desktop, Claude Code runs on the remote machine, not on the laptop where Omar types. The dev box itself therefore needs the network access that Claude Code requires. When the remote machine runs Linux and needs a proxy or a CA certificate, that proxy or certificate has to be set for SSH sessions. Omar asks his network team to confirm that the dev box has the access Claude Code needs, then sets the proxy and the CA certificate for SSH sessions before he starts work.